**What to do after correcting an agent's mistake**

After steering an agent away from an error, a skill author can write the fix into the skill itself. If the agent queried a soft-delete `users` table without `WHERE deleted_at IS NULL`, for instance, that correction becomes a new entry. Recording fixes this way ranks among the most direct means of iterative improvement in Agent Skills. The place for these entries is the skill's gotchas section, its list of environment-specific facts that defy reasonable assumptions.